**First time setting up the Anthropic Terraform provider for Claude Tag. What goes in the provider block, and where do I find my org's ID?**

Put your Claude Enterprise organization's ID in the provider block's `organization_id` argument. To find it, make that organization the active one in claude.ai and open **Settings > Account** (https://claude.ai/settings/account), where it appears as **Organization ID**.

The provider also needs an Enterprise Admin API key, and the key has to belong to that same organization. A check called the organization pin stops the provider if the key belongs to a different one, so a mismatched key halts the run.

Keep in mind that the Claude Tag API behind this is in beta and open to Claude Enterprise organizations only.